Dev is a data analyst who moves among a dozen repositories each week. He keeps copying the same few personal preferences for Claude Code into every project's notes, and he asks whether one place could cover all of them.

There is such a place. The claude-md-improver skill, which audits and improves CLAUDE.md project-context files as part of Anthropic's CLAUDE.md Management plugin, recommends putting user-wide preferences in `~/.claude/CLAUDE.md`. It calls these global defaults and describes the file's purpose as user-wide defaults across all projects. Dev can write his preferences there once.

The skill assigns other content to other locations. A project's primary context, shared with the team through git, belongs in `./CLAUDE.md`, and personal settings kept out of git belong in `./.claude.local.md`. The global defaults advice is one of five tips the skill has Claude share when presenting recommendations.